**Q: Our Zoom bot on Windows sometimes can't join, and when it does join we get no video frames. What do the join errors mean, and what are we missing for video?**

The partner-built Zoom plugin for Claude covers these cases in its quick reference for the Windows Meeting SDK v6.7.2.26830. `MEETING_FAIL_PASSWORD_ERR` means that the meeting password was wrong or that no password was provided. `MEETING_FAIL_MEETING_NOT_EXIST` means that the meeting number is invalid, and the advice is to verify that it has 10-11 digits.

Missing video has its own fix. When no video frames arrive, the quick reference says to call `StartRawRecording()` and `Subscribe()`, and to make both calls after joining the meeting.